Automatic import in Claude Desktop 5.11492.0 or later brings memory, instructions, and scheduled tasks into an Enterprise Admin Console organization, each with an exception. Memory is migrated unless the user paused it. Users' global instructions and **Instructions for Claude** are migrated unless they already set them in the organization. Scheduled tasks come over with their history, except one-time tasks whose time has passed.